**A tool that worked this morning fails after lunch**

Deshawn, a backend developer, has Claude Code reading tickets from a remote issue tracker that he signed in to from Claude Code. Halfway through the afternoon, in the same session, a lookup fails:

```text
MCP server "<name>" needs you to sign in again (run /mcp to re-authenticate)
```

The tracker is connected as a remote MCP (Model Context Protocol) server, and it rejected the credential on a tool call mid-session. An expired sign-in or token is one possible cause. Claude Code uses this wording for servers that you sign in to from Claude Code, and that group includes claude.ai connectors.

To recover, Deshawn runs `/mcp`, selects the tracker's server in the list, and signs in again from that server's menu.